**Tuning only the byte-level stream watchdog**

Claude Code has a byte-level streaming idle watchdog and an event-level one. Sometimes you want a different timeout for the byte-level watchdog without touching the other. Any value you pick is held between a floor of 10 seconds and a ceiling of 30 minutes, so a request for an hour ends up at 30 minutes. The variable that does this is `CLAUDE_BYTE_STREAM_IDLE_TIMEOUT_MS`, given in milliseconds, and for the byte-level watchdog it overrides `CLAUDE_STREAM_IDLE_TIMEOUT_MS`.

```json
{
  "env": {
    "CLAUDE_BYTE_STREAM_IDLE_TIMEOUT_MS": "300000"
  }
}
```